Whether a human view by Anthropic staff leaves an `anthropic_access` event depends on where the content was sent. Traffic through Claude Platform on AWS produces one, and so does traffic through Claude Models on Google Cloud (Anthropic managed). The same is true of Claude Code using an API key and of the Claude API (`api.anthropic.com`), apart from its Files and Message Batches APIs. Access Transparency, which is available to eligible customers, calls these four its covered surfaces.